"This part has no operations" is the false conclusion that a blank routing sheet would invite. To avoid it, the consolidated dataset emitted by `data-consolidate` in the claude-for-manufacturing plugin distinguishes missing data from an empty result. If there is nowhere to pull routing data from, the gap is stated by name in the report, and the workbook leaves out the `routings` tab entirely.